**Phrasebook: claude.ai wording and Admin API wording for project tags**

Owners manage Claude Enterprise project tags (beta) in the claude.ai interface, while developers see them as Admin API JSON. The two use different words for some of the same things.

| An owner in claude.ai says | The API shows |
|---|---|
| "tag" | tag key, an object of type `project_tag_key` |
| **Any value** | `"allow_any_value": true` |
| **Predefined values only** | `"allow_any_value": false` |

**"Tag" is the ambiguous word.** A project tag is a label on a claude.ai project, and it has two parts. With `cost_code` set to `CC-4410`, the category `cost_code` is the tag key and the code `CC-4410` is the value. When an owner says "I created a tag," the thing created is the tag key.

**"Any value" has an exception.** It permits any valid value apart from archived values. **Predefined values only** is stricter: a project can take only a value on the list that the tag key keeps.

**A translation in practice.** An owner reports that the tag `team` is set to **Any value**. A List Project Tag Keys response would show it as one object in the `data` array, alongside the top-level `next_page` field:

```json
{
  "data": [
    {
      "type": "project_tag_key",
      "id": "tkey_011CBw5RtN2mKq8sHbYx3LdZ",
      "key": "team",
      "allow_any_value": true,
      "created_at": "2026-11-12T16:40:09Z",
      "archived_at": null
    }
  ],
  "next_page": null
}
```